**Skills that "Publish to org" doesn't cover**

"Publish to org" is the Claude option, on Team and Enterprise plans where an owner has turned on publishing, for publishing a skill to one's organization. Three kinds of skill can't be published with it: skills that were shared with the user, Anthropic's built-in skills, and skills the user installed from the organization's library. The button may therefore be absent on any skill that the user didn't create.